Suppose a reviewer finishes an investigation on the last of the 7 calendar days allowed, writes a valid answer to the Case bucket, and Anthropic's scheduled check only reaches it afterward. That answer still counts. In the Enterprise Frontier Safeguards beta, timeliness depends on when your team wrote the file, provided that the file is valid. This is the rule for the Safety Case response file at `review-responses/<case_id>.json` (prefixed with `<organization ID>/` in Google Cloud Storage), which answers Anthropic's request to investigate a set of messages.